# Side by side: `created_at` and `updated_at` as sort keys for Claude Academy enrollments

The Admin API call `GET /v1/organizations/academy/enrollments` lists enrollments, the records of members' Claude Academy courses. It requires no parameters. Its `order_by` parameter takes one of two timestamp fields, and `order` takes `desc` (the default) or `asc`.

| | `created_at` | `updated_at` |
| --- | --- | --- |
| Role in `order_by` | The default | Must be requested |
| Meaning | When the member first enrolled | The latest of: Claude Academy recording the enrollment, a change of status or badge, a move to your organization |
| Works with the `updated_at` filters | No | Yes |

**Choose `created_at` for sign-up order.** One detail affects the oldest end of the list. Skilljar is the former course site, and an enrollment that came from it keeps the date from Skilljar. With `order=asc`, such a record is placed by its original Skilljar sign-up.

**Choose `updated_at` for change order or a cutoff.** To list enrollments whose latest change falls before a given moment, set a time to read to with `updated_at[lte]` or `updated_at[lt]`:

```
GET /v1/organizations/academy/enrollments?order_by=updated_at&updated_at[lt]=2026-10-08T18:04:10Z
```

Leaving the sort at its `created_at` default isn't valid for this purpose, because every `updated_at` filter needs `order_by=updated_at`. The time must also include a time zone, here the trailing `Z`.

**Neither field ranks members by activity.** The request above may look like a way to find idle learners, but a member who studies every day keeps the same `updated_at` until the status changes or another of the listed events occurs.

In SDK code the field's spelling follows the language: `UpdatedAt` in C# and Go, `updatedAt()` in Java, and `updatedAt` in PHP.